Connectors let Claude Cowork work directly with the systems used in a headcount reconciliation, and the user adds one for each tool Claude should use. Gusto supplies the active roster by cost center, employment type, and start date. NetSuite supplies the period's payroll postings to the general ledger (GL) by cost center. Google Drive is optional and supplies the approved headcount plan from the FP&A (financial planning and analysis) planning folder. Permissions and access stay under the user's control.